A technical writer named Mateo keeps leaving stray spaces and blank lines around what he types into Claude Code, and he deletes them by hand before pressing Enter.

A Claude Code mod can change the prompt for him by rewriting the event. A hook is a function that Claude Code runs on a named event, and its `next` argument calls the next handler. When the hook gives `next` a modified copy of the event, Claude Code acts on the copy. For a submitted prompt, the event is `prompt.submit`:

```javascript
on('prompt.submit', async ($, e, next) => {
  return next({ ...e, text: e.text.trim() })
})
```

The spread `...e` keeps the event's other fields, and only `text` is replaced. For a prompt typed as plain text, both later handlers and Claude receive the trimmed version.